**Q: I use Claude in Slack both in our team channel and in DMs. Is it the same setup either way, or does something change?**

A lot changes, because Claude Tag (Claude in Slack) ties access to where you talk to it. In a channel, access belongs to the channel. Claude uses the channel's connections, meaning the tools an admin linked for it, such as GitHub or Drive. It builds channel memory there, and the organization is billed.

In a one-to-one DM, access belongs to you. Claude works through your own claude.ai connectors, the conversation sits outside channel and workspace memory, only you see the work, and billing goes to your seat. Group DMs are a separate case from both of these.